Reviewing a teammate's firmware, Nadia notices that it takes each incoming filename from the Claude desktop app and writes straight to that location. The same filesystem holds the device's settings, and she asks whether that is safe.

The Hardware Buddy BLE protocol reference (REFERENCE.md in anthropics/claude-desktop-buddy) warns against it. In a folder push, where a folder dropped on the Hardware Buddy window is streamed to the device, each file is announced with a `path`:

```
{"cmd":"file","path":"manifest.json","size":412}
```

The desktop sends whatever filenames are in the dropped folder, so a device that accepts folder push should validate `file.path` before writing. Specifically, it should reject `..` and absolute paths. The one exception is a filesystem that holds nothing the maker would mind being overwritten. Since this device stores settings that the team wants to keep, the exception doesn't apply, and Nadia asks for the check.